Halfway through adding a webhook in GitLab, a platform engineer named Tobias has a token from Claude on his clipboard and isn't sure which box it belongs in. He is connecting his organization's plugin repository to claude.ai so that pushes update members' plugins, and the GitLab access token couldn't create the webhook itself.

The **Finish webhook setup in GitLab** dialog, which organization plugin sync shows in this case, names the GitLab field to use. The action depends on the name:

* **Secret token**: paste the token into GitLab's **Secret token** field.
* **Signing token**: select **Generate signing token** in GitLab, then replace the generated value with the token from Claude.

For a signing token, the value GitLab generates is not the one to keep. Tobias should finish while the dialog is open, because Claude shows the token once. GitLab configurations for plugin sync are in public beta.